**The HIPAA ineligible-feature 400 error on the Claude API**

A 400 `invalid_request_error` like the one below, returned to a HIPAA-enabled organization, means the Claude API request includes features that aren't eligible under HIPAA readiness.

```json
{
  "type": "error",
  "error": {
    "type": "invalid_request_error",
    "message": "The requested features are not available for HIPAA-configured organizations: code_execution."
  }
}
```

The message lists the features that the API refused, here `code_execution`. Remove them from the request and retry. A workload that needs those features and doesn't require HIPAA readiness should run in a separate organization.